**Verification pass and restricting outside knowledge**

A verification pass is a second request whose job is to check the answer the first request gave. Restricting outside knowledge is an instruction telling the model to answer from the document alone and leave out what it learned in training. Claude Academy's Introduction to Evals course lists both among five standard ways to make unsupported answers rarer, where an unsupported answer (a hallucination) is one the document doesn't back up.